**`tool_addition` and `tool_removal` blocks after the wait tool is dropped**

`tool_addition` and `tool_removal` blocks change the available tools partway through a Claude Messages API conversation. When a fix for an async tool error says to take the wait tool out of `tools`, each of these blocks that refers to the wait tool has to be deleted too. Earlier calls to the wait tool and their results may remain in `messages`. Removing the wait tool invalidates the prompt cache from the start.